"What's in the account right now" can become a sourced figure instead of a question put to the owner, provided the business banks on a platform that exposes its business and treasury account balances with history. Anthropic's cash-flow-snapshot skill, part of the small-business plugin, names Ramp as that platform and uses it for the forecast's opening balance. The skill also tells Claude to count each reimbursement a single time, since the same item may appear both in the Expensify expense tool and in Ramp.